Discovering nearby restaurants, comparing their menus, customizing an order and checking out can all be done inside one Claude conversation, according to a listing in the Claude marketplace on claude.com. The plugin that offers this sequence is Order by Cash App, and its description places every step, checkout included, "all in the conversation."